**The `tunnel` chart in release 3.0.0**

`tunnel` is the name of the Helm chart in the Claude Enterprise MCP tunnel stack. Release 3.0.0, dated December 15, 2026, shipped it with these values:

```text
Name:    tunnel
Version: 3.0.0
Digest:  sha256:0a37c8cdadc366611c92db24d0c13bb616484d036acf7454b1d275fe9d92aa17
```

The digest belongs to the chart alone. The release's two images, `tunnel-gateway` and `tunnel-client`, were each listed with a version and digest of their own.